**Q: My rationale memo came back with "— advisor to complete" in several spots and a blank Approval table. Did something break?**

Nothing broke. In the portfolio-rebalance-review skill of Claude for Financial Advisors, §3–§5 of the memo template hold the advisor's own reasons: why each change serves the client's interest, why the benefits outweigh the costs, and the alternatives weighed. Claude is told to write them only as the advisor gave them in the conversation, and otherwise to mark them "— advisor to complete".

The Approval table stays empty because nothing in the review establishes who approved a change. Claude is told never to fill in a name or date there and never to describe the memo as approved. The advisor and any reviewer the firm requires sign for themselves.